**Q: Moving from chat-only to Claude's unified HIPAA configuration, can an Owner re-enable everything afterward?**

No. After your Enterprise organization applies it, no setting turns these on:

- Cowork in the cloud and Dispatch
- Claude Code Review, Claude Security, and Claude Tag
- Self-hosted environments and MCP tunnels, including existing tunnels
- Web fetch in Claude Code (web fetch in Cowork is already unavailable)
- The built-in browser and "Skip all approvals" mode
- Claude Code usage and GitHub analytics, and Channels
- The plugin directory, team memory, and memory sync in Claude Code
- Export of Cowork and local sessions

Chat, Projects in chat, web search, and Research keep working. Claude Code in the terminal stays available with these limits. The configuration can't be undone.